**Connectors and Skills in Claude for M365**

Connectors and Skills are two ways to extend the Claude for M365 add-ins, which are Claude for Excel, Claude for PowerPoint, Claude for Word, and Claude for Outlook. They do different jobs. Connectors supply external context by linking outside tools to Claude. Skills supply reusable task recipes. When you sign in directly with your Claude account, both are enabled in your Claude settings. Through a third-party platform such as Amazon Bedrock, the connectors and skills on offer come from other places.